**Q: When an invited guest arrives, I assume I mark that in Zoom by patching their invitation. Correct?**

Check-in has its own operation. The Zoom Rooms API inventory in the partner-built Zoom plugin for Claude (`rooms.md`, repository anthropics/knowledge-work-plugins) lists it under the Visitor Management tag as a POST to a `checkin` path beneath the invitation:

```
POST https://api.zoom.us/v2/visitor/invitation/{invitationId}/checkin
```

The operation ID is `checkinVisitor`, and its summary is "Check in a visitor". The PATCH you had in mind, on `/visitor/invitation/{invitationId}`, is a different operation named `updateInvitation`, which is listed for updating an invitation. Both calls identify the invitation by its `invitationId` in the path.